**Q: Is there one settings screen for Claude Tag? I assumed I'd configure Claude Managed Agents there too.**

No on both counts. Claude Tag's settings live on claude.ai, but they are split across several pages, and each page owns a different kind of setting. The admin page handles access and behavior. The usage page holds spend limits. The Configure link that appears in Slack, in the footer of Claude's channel replies, leads to channel instructions. Personal connectors, set on your own claude.ai account, cover DMs and your own tasks in channels. Which page you need depends on what you are changing.

Claude Managed Agents is not set up on any of these pages. It is configured separately on the Claude Platform.